**My code treats `content` on a streamed user message as a plain string. Is that right for Managed Agents sessions on Amazon Bedrock?**

Not according to Anthropic's example. In the sample `user.message` event from the Stream Events endpoint (`GET /anthropic/v1/sessions/{session_id}/events/stream`, Managed Agents beta on Amazon Bedrock), `content` is an array of blocks. A block is an object with its own `type`, and the sample holds one text block:

```json
"content": [
  {
    "text": "Summarize claim 2291.",
    "type": "text"
  }
]
```

The words of the message sit in the block's `text` field, one level below `content`. Change your code to loop over the array and read `text` from blocks whose `type` is `"text"`. The block's `type` is distinct from the event's top-level `type`, which is `user.message`.